A hair salon owner has a short break between clients and wants to choose among several post designs. Watching them arrive one by one, each after its own wait, would use up the whole break.

The canva-creator skill in Anthropic's small-business plugin tells Claude not to generate Canva designs sequentially. Making them one at a time means the owner waits through N round trips, one per design, instead of one. The skill's example of the slow approach has an owner watching eight designs appear over 10 minutes.

Claude instead fires all generation requests within a batch at once and polls the jobs concurrently. Once all jobs complete, it exports each design, verifies it visually, and then presents the selection so the owner can choose from the full set together.